**Newbie question: my Claude-powered inventory bot should check stock levels and then write a reorder file. What can Claude do unaided?**

Neither step, as it happens, and for two separate reasons. Checking stock is a fetch. Your database contents are specific to your system, and anything outside Claude's training data or particular to your environment needs a tool to retrieve it. Current prices and today's weather fall in the same group.

Writing the reorder file is an action with a side effect, like sending an email or updating a record. Claude can describe such an action in text, but only a tool can perform it. With tool use in the Claude API, Claude emits a structured request for each step, your code runs it, and the result flows back into the conversation.